**How far Claude can reach into Google email**

Email that you can't open yourself is out of Claude's reach too, because your current Gmail permissions carry over. Data from any Google account other than the connected one is also off limits, and for each question Claude pulls the least information it needs to answer. Sign-in happens directly with Google. These rules define data handling for Claude's Gmail connector.